The keep-alive approach on Claude Fable 5.2, Claude Fable 5.1, Claude Mythos 5.2 and Claude Mythos 5.1 means leaving a prompt cache entry on the default 5-minute TTL (time-to-live) and refreshing it with small requests while the application is idle. For pauses of 5 to 60 minutes, this usually costs less than the 2x write that the 1-hour TTL demands. At these models' prices the keep-alive comes out ahead unless pauses regularly approach an hour.